**Q: Which return codes are worth handling when I start a local recording with the Zoom Meeting SDK on Windows?**

The error-handling example in the Zoom plugin's local-recording guide (Anthropic's knowledge-work-plugins repository) switches on the `SDKError` from `StartRecording(startTime)` and names five cases. `SDKERR_SUCCESS` means recording started. `SDKERR_NO_PERMISSION` means there is no permission to record, so the example requests it. `SDKERR_WRONG_USAGE` means recording can't happen now, possibly because the meeting hasn't started. `SDKERR_SERVICE_FAILED` reports that the recording service failed, and `SDKERR_NO_RECORDING_IN_PROGRESS` reports no recording in progress. A default branch prints any other error. This shortened version shows two cases, where `g_recordController` is the `IMeetingRecordingController`:

```cpp
SDKError err = g_recordController->StartRecording(startTime);
switch (err) {
    case SDKERR_SUCCESS:
        std::cout << "Recording started" << std::endl;
        break;
    case SDKERR_WRONG_USAGE:
        std::cerr << "Cannot record now (meeting not started?)" << std::endl;
        break;
    default:
        std::cerr << "Error: " << err << std::endl;
}
```